**We're running Claude Code as a non-coding agent in an unattended pipeline. If I swap in my own system prompt, the built-in safety instructions still apply underneath, right?**

No. Replacing the prompt drops all of Claude Code's default prompt, tool guidance and safety instructions included, and you become responsible for whatever your task still needs.

A replacement flag does suit your case, though. Use `--system-prompt` or `--system-prompt-file` when the surface, identity, or permission model differs from Claude Code's, and a non-coding agent in a pipeline that no human watches is a typical example:

```bash
claude -p --system-prompt-file ./custom-prompt.txt "query"
```

Write any guidance the agent still depends on into that file.